The completion checklist of the Default Attack Surface Reduction stage, in the Claude Security plugin's attack-surface-analysis skill, requires every proven candidate to be classified on all four reachability axes: authentication, interaction, configuration gating and protocol session state depth. It also requires every reported candidate and gate claim to be confirmed by a clean agent, a validator that is given the claim but not Claude's trace or notes. Refuted and unresolved items are recorded separately and excluded from all counts.